An analyst at an insurance company is tired of waiting for IT and asks whether she can fetch Claude from the website onto her work PC. The desktop support lead has to decide what to tell her and the rest of the staff.

The answer on managed Windows devices is no. The Windows download on claude.com/download is Claude Setup (`Claude Setup.exe`), an interactive installer meant for one device. When no administrator approves it, Claude Setup can offer the legacy `.exe` install. That install lacks the virtual machine that Claude Desktop runs for tasks, where Claude works with files and tools on the device, so it limits what Claude can do in them.

For Claude Desktop on third-party (3P), the support lead should deploy the `.msix` package or the offline installer to managed Windows devices, and tell users not to run Claude Setup.